**`ListInventoryReports` and `ReadInventoryManifests`**

`ListInventoryReports` gives the verify role `s3:ListBucket` on `inventory/*` and `safeguards-data/inventory/*`. `ReadInventoryManifests` adds `s3:GetObject`, limited to `manifest.json` and `manifest.checksum` files there. Both belong to the review-only Amazon S3 Terraform file for Enterprise Frontier Safeguards (EFS), and both were unused by Anthropic when it was written. The verify policy grants no object access under `slab/`, `media/`, `transcripts/` or the review prefixes.

```hcl
Resource = [
  "${local.bucket_arn}/inventory/*/manifest.json",
  "${local.bucket_arn}/safeguards-data/inventory/*/manifest.json",
  "${local.bucket_arn}/inventory/*/manifest.checksum",
  "${local.bucket_arn}/safeguards-data/inventory/*/manifest.checksum",
]
```